To check new or modified files for security issues, have fixes applied and get the code re-scanned until it is clean, a Claude Code user with the Aikido Security plugin installed runs one slash command:

```
/aikido:scan
```

That command covers the scan, the fixes and the repeat scans together.